`items.models` is a read-only list of strings in the `anthropic_rate_limits` data source of the Anthropic Terraform provider (public beta). It holds the model names, aliases included, that a rate-limit entry's limits apply to. The attribute is `null` when `group.type` is not `"model_group"`. Because the list covers the models that the organization has access to, it can differ between organizations.

```hcl
data "anthropic_rate_limits" "families" {
  group_type = "model_group"
}

output "covered_models" {
  value = data.anthropic_rate_limits.families.items[0].models
}
```